# Worked examples: reading two diagnostic commands for Claude Code

## Example 1: an update that stalls on a Mac

Priya runs a Claude Code release older than v2.1.214. Her `claude update` freezes after `Checking for updates`. On these versions, a directory at one of the shell configuration paths that the command scans causes exactly that, so she inspects them:

```bash
ls -ld ~/.zshrc ~/.bashrc ~/.bash_profile ~/.bash_login ~/.profile ~/.config/fish/config.fish
```

Several paths come back with `No such file or directory`. She dismisses those, since a path with nothing at it isn't responsible. The line for `~/.bashrc` starts with `d`, which marks a directory. She could move it aside, but she chooses to upgrade to v2.1.214 or later. As `claude update` can't complete on her version, she runs the install script again:

```bash
curl -fsSL https://claude.ai/install.sh | bash
```

## Example 2: a 32-bit error on Windows

Marco's install fails with "Claude Code does not support 32-bit Windows". Claude Code requires a 64-bit operating system, yet the message alone doesn't prove that his is 32-bit. In the window that showed the error, he types:

```powershell
[Environment]::Is64BitOperatingSystem
```

It prints `True`, so the operating system is fine. He had opened `Windows PowerShell (x86)` from the Start menu, an entry that runs as a 32-bit process and sets off the error on 64-bit machines too. He closes it, opens plain `Windows PowerShell`, and reruns the install command. Had the output been `False`, his Windows edition would be 32-bit and unsupported.